Priya builds a shopping-cart widget as an MCP App, an interactive interface that Claude renders in an iframe each time it calls her tool. Older copies disable themselves through instance supersession: every copy announces a server-minted `{createdAt, seq}` key on a `BroadcastChannel`, and the newest one wins. In testing, a new cart occasionally appears while the old carts stay clickable for a while.

The cause is the default listener for `toolresult`, the event from the `@modelcontextprotocol/ext-apps` SDK that delivers the tool result. That listener waits for the event before announcing, so a slow event keeps the widget out of the election.

Priya replaces the listener with one that resolves a promise with the server key. After `connect()`, she races that promise against a short timeout. If she falls back to a client timestamp on timeout, she must never compare it against a sibling's server key.